**An internal tool created my Anthropic profile, and its login expired. I figured "Sign in with your Console account" in Claude Code's /login refreshes any profile. Correct?**

No. That option renews an Anthropic credential profile written by the keyless Console sign-in or by the Claude Platform CLI's `ant auth login`. For a profile that another tool created, choosing **Sign in with your Console account** leaves the profile as it is and creates an API key instead, so the profile's credential stays expired.

To renew the profile itself, sign in again with the tool that created it. If an administrator provisioned the profile's credential, ask that administrator to issue a new one. Running `/status` in Claude Code confirms which profile and credential source are active.